"Ship Code Faster with Claude Code on Vertex AI", a webinar on Anthropic's claude.com site, sets out several aims for its viewers. It intends to explain Claude Code's core capabilities and how they map to real development workflows. It also promises clarity on feature availability between Claude Code and Vertex AI, so that developers "can make architecture decisions without ambiguity". A further aim is teaching best practices for building with Claude Code on Google Cloud.